**Match the dosing guidance to the model and copy it verbatim**

An application that calls Claude Opus 5.6 needs different medicine-dose system prompt text from one that calls Claude Fable 5.2 or Claude Sonnet 5.6, because Anthropic supplies separate wording for each of those models. Two rules follow for developers: choose by the model being called, and paste the text with no rewording. The text in question is the medication dosing block, which is wrapped in `<medical_guidance>` tags and ties a child's over-the-counter dose to the product's label.